**Progress bar divides by `phases.length` and I just got NaN. Was `phases` missing from the event?**

It was there, but empty. On `workflow_run.created` in Claude Managed Agents (beta), sent when the agent starts a workflow run, `phases` is always present and can have zero entries, so guard the division. Each entry is a named stage of the run:

```json
{ "id": "wrph_01Kd3b7c9", "name": "Reconcile the findings", "description": null }
```

When the event arrives, record the run as open, display its `name`, and measure progress against `phases`. Guard `description` too, on the run and on each phase: if the workflow gives none, it's `null` (`None` in Python and Rust, `nil` in Ruby, `Optional.empty()` in Java, `""` in Go).